**Tools available to a Claude Agent SDK agent**

The Claude Agent SDK's Hello World example for TypeScript lists tools that an agent can use, arranged in five groups. The list shows tools that are included and is not presented as complete.

- File operations: `Read`, `Write`, `Edit`, `MultiEdit`, `NotebookEdit`
- Search: `Glob`, `Grep`, `WebSearch`
- Execution: `Bash`, `Task`
- Utilities: `TodoWrite`, `WebFetch`, `BashOutput`, `KillBash`
- Planning: `ExitPlanMode`

The `allowedTools` option of `query()` takes an array of such tool names.